A children's ministry director at a church with more than one campus thinks in terms of families, campuses and volunteer background checks. He asks whether a Claude connection to the church's records has tools with matching names. The Planning Center listing in the Claude marketplace includes six people tools beyond its form, note, list, workflow and field tools:

```
people_search
people_households
people_background_checks
people_church_campuses
people_current_organization
people_tabs
```

Three of them match his terms by name: `people_households`, `people_church_campuses` and `people_background_checks`. Connecting Planning Center to Claude lets him interact with ministry data through natural conversation. He connects with his own account, as each user does, so Claude only sees what his Planning Center permissions allow.